**Half-finished turn with both my own tool calls and a dangling server tool call. No token. What has to happen to them before I send a follow-up message?**

Under the Claude API's Resumable Messages beta, the two kinds get different treatment.

Your `tool_use` blocks need answers: place a `tool_result` for each one at the very start of the new `user` message, except for skipped calls.

A `server_tool_use` or `mcp_tool_use` block that has no result gets removed from the turn, unless it's a skipped call.

Refusals change the first step. When the turn ended in a refusal, don't execute the calls, and send error results as the `tool_result` blocks. The `user` message then goes after the turn's complete blocks.